**`defer_loading: true` and preserved thinking**

A tool marked `defer_loading: true` sits outside the tool comparison made by the preserved-thinking prefix check until something references it. That check on the Claude API tests whether content before a replayed `thinking` block is unchanged, and it normally compares each tool by name, description and `input_schema`. The exemption for a deferred tool is conditional and ends once the tool is referenced. This matters on models that run the check, such as Claude Fable 5.1.